A maintenance technician at a factory hears that management plans to bring AI onto the production floor and wonders whether it means the people who know the machines will be pushed aside. One account from a manufacturer describes a different split of the work. David Humphreys, Chairman and CEO of TAMKO Building Products, a maker of asphalt roofing shingles, summed up his company's AI-driven manufacturing improvements this way in an interview with Anthropic: "Our people made the changes. AI did the heavy lifting of figuring out what to change."

At TAMKO's polyester mat plant in Columbus, Kansas, he said, the team gave AI years of process data, drawings and manuals. Employees then took the best ideas to the floor, where they optimized production settings, installed new equipment and added automated controls.